A school district's PCs run an older Claude Desktop build. Marguerite, the district's technician, pushed a policy with a single configuration re-check setting, `configRecheckIntervalMinutes`, and then found that the proxy values entered locally were being ignored, although her policy never mentioned a proxy.

Her devices run a version before Claude Desktop 18.19841.0. On those versions, most app-behavior keys (the settings for things like update policy, restart windows and network proxy that a managed profile can hold without managing the whole configuration) formed one group. A profile or policy that set any of them made Claude Desktop ignore other sources' values for the whole group.

While the district stays on those versions, Marguerite puts every app-behavior key that she uses into the policy, including `egressProxyUrl`. She leaves out any key that a device's version doesn't recognize until that device has been updated.